A travel agency's itinerary builder, written in Java, is switching to a service account key. The colleague who created the key mentions that it belongs to the whole organization, and the developer wonders how the requests will indicate which workspace they are for.

With the Anthropic Java SDK, the application names the workspace in a request header. When the API key is a personal or service account key scoped to the organization, set the workspace ID as the value of `anthropic-workspace-id`. The key itself is supplied in the usual ways, for example through the `ANTHROPIC_API_KEY` environment variable read by `AnthropicOkHttpClient.fromEnv()`.

The Java SDK has a per-request option for this, described under "Select a workspace" on Anthropic's Developer API keys page. The itinerary builder therefore needs two values in its configuration: the organization-scoped key and the ID of its workspace.